**Migration skills in the Confidence plugin**

The Confidence plugin for Claude Code includes dedicated migration skills, each built for moving feature flags from one other platform to Spotify Confidence. Four source platforms are covered: PostHog, Eppo, Statsig and Optimizely. These skills sit beside the plugin's other features, which include tools for managing flags, search over the Confidence documentation, and guided onboarding for new accounts.